Mei leads strategy at a furniture maker and already uses Claude as an assistant. She wonders whether it could also keep her informed about her own brand, her market and her rivals as things happen, using the tracking projects her team maintains.

The listing for the Brand24 app in the Claude marketplace makes that claim. It says the app makes Claude "more than just an AI assistant", turning it into "a powerful source of real-time brand, market, and competitor intelligence powered by your Brand24 projects." The wording is the listing's own, and it carries a condition: the intelligence comes from the user's Brand24 projects. For Mei, this means adding the Brand24 app to Claude and asking questions about her brand, competitors or campaigns, with answers based on her team's Brand24 data.